A language-learning app on Claude Platform has an Amazon S3 bucket that gets refused for Transcripts and Safety Cases, and that refusal stops the entire workspace save. The developer would be content, for now, to store just the workspace's Sealed Safety Data in the bucket.

Customer-owned storage in Enterprise Frontier Safeguards (EFS, in beta) has two settings on the workspace's **Data retention** page in the Claude Console: **Sealed Safety Data storage** and **Safety Case and Transcript storage**. To save the first alone, she selects her bucket there, picks **Not copied to your storage** under **Safety Case and Transcript storage**, and saves.

The page might not offer **Not copied to your storage**. In that case she contacts her Anthropic account team. This route applies to Claude Platform, as distinct from Claude Platform on AWS or Claude Models on Google Cloud (Anthropic managed).